**Legacy ZDR for a self-hosted server, with and without a model gateway**

Legacy ZDR (legacy zero data retention), if your organization has that arrangement, covers the calls that a self-hosted Claude Managed Agents server makes to the Claude API. The coverage matches what other Messages API calls get. Some models carry a data retention requirement of their own, so check the model you use. If the server sends its model calls to a model gateway, the applicable terms are those of the provider that the gateway sends the calls to.